**A colleague called Apify a single web scraper. Is that accurate?**

That description is too narrow. In its Claude marketplace listing, Apify presents itself as a marketplace of many tools rather than one scraper, and it claims to be "the world’s largest marketplace of tools for web scraping, crawling, data extraction, and web automation." The "largest" ranking is the listing's own claim about Apify. Four kinds of work are named there: scraping, crawling, data extraction and web automation. The same listing speaks of thousands of tools, which Apify calls Actors.